**Q: My agent in the "Ship Your First Managed Agent" workshop just finished its turn and wrote a file, but listing files showed nothing at first. I figure there's a short delay?**

That matches what the workshop documents. Its `AGENTS.md`, in Anthropic's anthropics/cwc-workshops repository, says that files a Claude Managed Agents agent writes under `/mnt/session/outputs/` show up a few seconds after the turn ends. The call that lists them is:

```python
files.list(scope_id=session_id)
```

The statement is about files under `/mnt/session/outputs/`, so that is the location to confirm if a file is still missing after a few seconds. File output is the subject of Part 4 of the workshop, which adds a postmortem PDF.